"Private" is the label that the results of a move from standalone Claude Design to Claude show for work an organization owner can't open, and project rows there don't name an owner. Neither the results nor the standalone version lets an organization owner see everyone's projects or who owns them. "Move everything" still moves private work, but downloads leave out other people's private projects. Owners should ask people to check their own projects before December 14, 2026.